**Past, present and future: the time windows of the alts-brief portfolio read**

In Anthropic's Claude for Financial Advisors plugin, the alts-brief skill reads the portfolio platform with a different window for each part of the data. Laid out in time order, the parts look like this.

**Past: the lookback window.** Private-fund cash movements cover the lookback window, which by default runs since the last brief, or trailing 12 months for a first brief. It ends at the advisor's cutoff date if one was given. When Addepar is connected, it supplies these movements by matching recent capital calls, contributions and distributions to activity in the cash accounts, which shows whether a call cleared and not merely whether it was announced. The matches are Addepar's own; anything it left unmatched is reported that way, and the skill does not have Claude pair items itself.

**Present: latest reported.** Balances, the investment policy statement (IPS) target for alternatives and household assets under management are the most recent figures the platform reports.

**Future: no cutoff.** Upcoming capital activity is every future-dated call the platform returns and is never cut to the lookback. Addepar returns these calls by fund and date together with the household's cash balances, which lets coverage be assessed against real cash. This part is forward-looking only, so calls that already happened are not in it.

**Dates held outside the platforms.** Capital call notices, subscription agreements, K-1s and quarterly letters often contain terms and dates that the platforms don't expose. If the firm's document store is connected, the skill offers to search it for these. If it isn't connected or the search finds nothing, the skill notes that in one line and does not block or delay the brief.